`.claude-plugin/plugin.json` is the Plugin manifest, and it must be among the files uploaded to Create Plugin Version in the Claude Plugins API, which serves Claude Enterprise organizations only. The `name` in that uploaded manifest must equal the `name` of the Plugin receiving the version. When files are sent one per part, the manifest goes under its path:

```bash
-F 'files[]=@plugin.json;filename=.claude-plugin/plugin.json'
```